"Common Drift and Breaks", the Contact Center troubleshooting guide in the Zoom plugin for Claude, lists three checks for a native service that does not respond. Step one is to move SDK initialization earlier in the app lifecycle. Step two is to validate the item/channel pairing, since a wrong channel item (an `entryId` versus `apiKey` mismatch) is a likely cause. Step three is to register listeners before `fetchUI` is called.